**Valid JSON, still a 400**

*The request shape looks right, but the Messages API returns 400 as soon as I use async tools. What besides my JSON could cause it?*

Check the model and the organization. Async tools start with Claude Opus 4.8, and an older model rejects them. They also aren't available to an organization with HIPAA readiness enabled, whichever model you pick. In both cases the 400 error comes back for a request that has any one of three things: the wait tool (`"type": "wait_20261101"`), a running result (a `tool_result` with `status: "running"`), or a late result (any result for a call after its first one). On the Claude API, the Models API value `capabilities.async_tools.supported` settles the model question.